# Briefing: what the Zoom plugin's Session Join Pattern guide covers and requires

**Location.** The Zoom plugin is a partner-built Claude plugin for planning, building and debugging Zoom integrations, published in Anthropic's knowledge-work-plugins GitHub repository. One of its Video SDK examples for Linux is `skills/video-sdk/linux/examples/session-join-pattern.md`.

**Scope.** The guide describes itself as "a complete, working example of joining a Zoom Video SDK session on Linux, including JWT generation, session configuration, event handling, and cleanup."

**Credentials.** Joining a session requires a JWT (JSON Web Token), a point that the guide marks as critical. The developer produces this token from the SDK credentials, meaning the SDK key and the SDK secret, so both need to be on hand before a join can be attempted.

**Packages.** After running `sudo apt update`, the guide installs its system dependencies with `sudo apt install -y`. The full list, grouped here by name, is:

- Build tools: `build-essential`, `gcc` and `cmake`.
- Development packages: `libglib2.0-dev` and `liblzma-dev`.
- The eight `libxcb` packages: `libxcb-image0`, `libxcb-keysyms1`, `libxcb-xfixes0`, `libxcb-xkb1`, `libxcb-shape0`, `libxcb-shm0`, `libxcb-randr0` and `libxcb-xtest0`.
- The remaining libraries: `libgbm1`, `libxtst6`, `libgl1`, `libnss3`, `libasound2` and `libpulse0`.

**Logs.** The prerequisites end by creating a directory for logs in the user's home folder:

```bash
mkdir -p ~/.zoom/logs
```

**Order of material.** The guide presents these prerequisites first, follows them with token generators in Python and in Node.js, and then turns to a complete C++ implementation that begins with the header file `BotDelegate.h`.